Whoever built an eval almost always has context that Claude, as its auditor, lacks: a constraint, a deadline or a deliberate tradeoff. For that reason an audit report should not read as a list of directives. It should describe the observation, explain its possible importance, propose a single concrete change and leave the choice to the user, in wording like "something worth looking at is…". These instructions to Claude are in "Reporting findings to the user," part of `audit.md` in Anthropic's eval-audit-and-sweep skill.